**Why is my self-hosted Claude Managed Agents server fetching a fresh gateway token for every single model call? I assumed it always cached them.**

Storing a token depends on expiry information being present. With the `oauth_exchange` credential supplier, which trades your callback's signed assertion for a short-lived access token, two places can carry it: the `expires_in` field in the OAuth token endpoint's reply and the `exp` claim in the token.

If both are missing, the server still sends the token to your model gateway, but it does not store it. The result is what you see: another token request on each model call. Check whether your token endpoint's reply includes `expires_in` and whether the token has an `exp` claim.